A session on self-hosted Claude Managed Agents can be followed outside the terminal, on a console page that refreshes as the agent works and lets you send it a message. Getting there on the Docker Compose stack requires the mock sign-in provider to be running, with throwaway data only. On the machine hosting the stack, browse to `http://127.0.0.1:8400/` and click **Continue with SSO**. After signing in, the session appears under **Sessions** in the sidebar. The account to select at sign-in is the demo administrator, **alice**.